**What structured outputs take over from a prefill**

Structured outputs, set with `output_config.format` in the Claude Messages API, make the response follow a JSON schema. That makes them the replacement wherever a prefill (a last `assistant` message for Claude to continue) served to get schema-following JSON. An `enum` in the schema goes further and limits a value to fixed options. The limit has one exception: capitalization, on Claude 5.5 and earlier models.